Lucía's laptop shut down partway through an overnight translation of her startup's backend. In the morning she wonders whether she must start again or work out by hand where things stopped.

With the Claude Code Migration Kit she does neither, because of how `prompts/04-translation-kickoff.md` defines the work queue for Step 3. The queue is every entry in `migration/manifest.tsv` that has no translated file on disk yet. The manifest maps each source path to its target path, so a finished file drops out of the queue once it exists. The kit puts the result plainly: "reruns resume for free."

The prompt tells Claude to use a workflow and to work down the queue in batches. Batch size is a placeholder, written `[100]`, which the person running the migration fills in. When Lucía reruns the prompt, the queue holds only what remains untranslated.